**Q: What does growth-pulse get out of Mailchimp?**

In growth-pulse, a skill in Anthropic's Small Business plugin, Mailchimp covers email as a channel and feeds three views of the growth brief:

- **Campaign return** comes from campaign analytics with revenue attribution: opens, clicks and attributed revenue per campaign.
- **Channel trend** comes from e-commerce analytics, which supply the email-attributed slice of revenue.
- **Lead volume** comes from audience-growth analytics, meaning subscribers added and lost in the period.

The attributed revenue is Mailchimp's own claim. The skill therefore has Claude report it as the email channel's number and keep it out of any single blended figure.